Lucía's GKE cluster now lists two Agent Sandbox API versions. She tries an upgrade from a laptop with Helm 4.1.0, and the chart refuses it.

Helm 4.0.0 to 4.1.0 deletes an object whose API version changes, so the `cma-sandboxes` chart for Claude Managed Agents refuses any upgrade with those versions while `v1alpha1` and `v1beta1` are both served. With a Helm version outside that range, she runs step 1 of the `v1beta1` migration:

```sh
kubectl -n cma delete sandboxwarmpool cma-sandbox
helm upgrade cma oci://us-docker.pkg.dev/anthropic-public-registry/sandboxes/charts/cma-sandboxes --version <newer version> --namespace cma -f cma-values.yaml --wait
kubectl -n cma rollout restart deployment cma-dispatcher
```

The warm pool of ready pods is empty on GKE, and what the earlier controller recorded on it would stop a later `helm upgrade`. Before upgrading, Lucía moves digests or `image.tag` if set and removes any `gke.sandboxAPIVersion: v1alpha1`. The dispatcher takes `v1beta1` when it restarts.